**Q: I'd like to show the agent's reply as it's being written. How do previews work in Claude Managed Agents on Bedrock, and why can't I find them in history?**

Opt in on the stream connection with the `event_deltas[]` query parameter, for example with the value `agent.message`. In the Managed Agents beta on Amazon Bedrock, that connection then receives `event_start`, which opens a preview of a buffered event (the complete event delivered later) and carries only that event's type and id. Zero or more `event_delta` events with the same event id follow, and the buffered event with that id normally concludes the preview. If the model request ends early, `span.model_request_end` closes it.

Both preview events go only to connections that opted in, and they never appear in event history.